Integration tests for a pet adoption matching service use stand-in agents. To imitate the model that gives the main agent guidance, a developer copies the name seen in the event log, `anthropic.advisor`, onto a stub agent and lists it among the helpers. The request comes back as a 400.

The name is taken. In Claude Managed Agents (beta), the advisor is a model that the primary thread consults mid-turn, enabled in the agent's `multiagent` block with `"advisor": {"type": "enabled", "model": "claude-opus-5-6"}`. An enabled advisor reserves the name `anthropic.advisor`, and listing an agent with that literal name is then rejected.

The platform uses the name for the threads that it spawns for consultations, which is why it showed up in the log. Renaming the stub to something like `matching-reviewer` clears the conflict. The renamed stub is an ordinary roster agent, not the advisor.